A secondhand furniture marketplace has sellers upload a photo and sometimes an assembly manual. Its Rust developer is about to add an encoding crate to turn those files into text before sending them to Claude.

That step is unnecessary, because the Claude API Rust SDK (the `anthropic` crate, in beta) base64-encodes images and PDFs itself. For an image, pass the raw bytes and a media type to `ImageBlockParam::from_bytes`, convert the block with `.into()`, and place it beside a text block in one user message:

```rust
let turn = MessageParam::user([
    ImageBlockParam::from_bytes(bytes, Base64ImageSourceMediaType::Png).into(),
    ContentBlockParam::text("Write a listing for this chair."),
]);
```

In this example `bytes` holds a PNG file. The PDF manual has its own constructor, `DocumentBlockParam::from_pdf_bytes(bytes)`, which takes just the file's bytes.